`asyncio.create_task(drain())` is how a Python webhook handler starts the background drain for a Claude Managed Agents self-hosted sandbox, where `drain()` is your coroutine that empties the work queue. Keep a reference to the task if your framework may garbage-collect it. TypeScript does the same job with a detached promise, and Go with a goroutine off `context.Background()`. In all three languages the process must stay alive until the drain finishes.

```python
asyncio.create_task(drain())  # keep a reference if your framework may GC it
return {"status": "accepted"}
```